While debugging a stubborn service, a site reliability engineer named Karl gives Claude Code a path called `logs/current` and asks Claude to look inside. He has forgotten that someone set that name up as a shortcut into `/proc`. Claude Code answers with an error of this form, with his path filled in:

```text
Cannot use '<path>': it is or leads to a device or process file
```

The message covers both a path that is itself a device or process file and a path that leads to one, which is why an ordinary-looking name can trigger it. The fix in Claude Code is to give Claude a path that doesn't lead into `/proc` or `/dev`. Karl finds the service's regular log file, confirms that its path stays out of those two directories, and hands that path to Claude.